**Worked Example: From Gate Questions to a Ranked Row**

This hypothetical case follows the `ai-readiness` skill from the private-equity plugin in Anthropic's anthropics/financial-services repository. Two portfolio companies, A and B, both want to automate invoice processing.

Claude applies the skill's three gates. Company A can produce a clean invoice feed with no 6-month data project, a member of its management team will drive the work, and one team can pilot one workflow in 30 days on off-the-shelf tooling. With three yes answers, A is Go.

Company B has the feed and a real owner, meaning someone who will drive the project and not a sponsor who will "support" it. Asked about a 30-day pilot, however, its answer opens with "first we'd need to...". Under the skill, that wording means the use case is not a quick win, and any no makes B a Wait with a note on what unblocks it.

Each leverage point then gets its one-line record: what it replaces, the FTE-hours per week saved (assumed at 30-50% and not 100%), and whether it is an off-the-shelf purchase or a light build.

Both opportunities join a single list holding every leverage point from every company. The ranking weighs dollar impact (annualized EBITDA contribution, which is cost out plus revenue lift, net of tool cost), speed to value (months to first measurable result), and probability (discounted for data quality, change management risk and management team capability). The table's columns are Rank, Company, Opportunity, Est. EBITDA ($), Months to Value, Gate and First Step. A's Gate cell reads "Go", and B's follows the form "Wait — [blocker]".

Should two opportunities tie, the one with less than 18 months of hold period remaining is favored, since it must move now or not at all.